**The same note, two possible containers**

When Claude says what it is about to do before running a tool, the model decides which content block carries those words. Models without support for the feature return them as `text`. On `claude-fable-5`, `claude-fable-5-1`, `claude-fable-5-2`, `claude-mythos-5-1`, `claude-mythos-5-2`, `claude-opus-5-5`, `claude-opus-5-6`, `claude-sonnet-5-5` and `claude-sonnet-5-6`, they arrive as `thinking` blocks, except that brief remarks from Claude Opus 5.6, Claude Sonnet 5.6 and Claude Sonnet 5.5 remain `text`. The `thinking` form is the Claude API beta feature named progress updates.